**Spotting a known bug in a fresh conversation**

In a Claude Cookbook code review demo dated May 22, 2025, Claude Sonnet 4.6 was given an async API client in a brand-new conversation and identified its shared-mutable-state bug with no re-learning. It had looked at its stored notes before reviewing. Those notes came from an earlier session on a threaded web scraper, where it had recorded the race condition's symptom, cause, solution and red flags. This carry-over is called cross-conversation learning, and it comes from the Claude API memory tool, `memory_20250818`, which was in beta at that date.